**Which providers can sit behind one gateway**

On the AWS side, an organization can send Claude Code inference to Amazon Bedrock or Claude Platform on AWS. With Google, the options are Google Cloud's Agent Platform and Claude Models on Google Cloud (Anthropic managed). Microsoft Foundry is also available, and so is the Anthropic API itself. Each of these six providers can be configured as an upstream, the destination for forwarded inference, in a self-hosted Claude apps gateway.